The read-endpoint rate limit in Claude Managed Agents (beta) stands at 1,200 requests per minute for each organization. Retrieve, list and stream are examples of the operations it covers, so a stream request is treated as a read. Endpoints that create resources such as agents, sessions and environments fall under a different limit, 300 requests per minute. Spend limits and usage-tier rate limits for the organization apply on top of it.